Six inputs feed a weekly on-call handoff: pages and incidents with their state, severity and resolution (`pager`); alerts, discussion and alerts left without a thread (`alert-channels`); merges/PRs on on-call-relevant paths, reverts and deploys (`code`); the week-over-week trend of health signals listed in `ONCALL.md` (`metrics`); all `lessons.md` entries appended during the shift; and the history of each incident record. The window defaults to the week since the previous handoff. Sweeping all of them, fanning out across every capability that `STACK.md` maps to a connected tool, is what the `handoff` skill in Anthropic's On-Call Kit asks of Claude.